**Q: If a memory gets moved to a different path, it gets a new ID too, so I should track memories by path. Is that how `anthropic_beta_memories` works?**

No, the ID survives the move. In the Anthropic Terraform provider, each item from the `anthropic_beta_memories` data source has an `id` attribute holding the memory's unique ID, in the form `mem_...`. It stays the same when the memory's path changes, so `id` is the stable reference while `path` can change. It is also the value to pass when you want to retrieve, update or delete that memory.